# How to tune the Claude Code extension for VS Code in a large workspace

These steps cover changes that reached the Claude Code extension for VS Code in versions 2.1.326 (November 16, 2026) and 2.1.327 (November 17, 2026).

**1. Put `rg` on your `PATH`.** An @-mention refers to a file in the chat, and typing one searches the workspace for matching files. Version 2.1.327 made that search faster in large workspaces, on the condition that `rg` is on your `PATH`.

**2. Type file names with more care.** With the faster search, results rank much as they do in the terminal version of Claude Code, and typos are tolerated less. If an expected file is missing from the list, check the spelling first.

**3. Read problem reports across the whole run of edits.** When Claude makes several edits in a row, 2.1.327 had the queued edits share one wait for new problems. The run finishes sooner, but a problem may be reported with a later edit than the one it belongs to. When a problem appears beside the last edit, look back over the earlier ones as well.

**4. Turn off prompt suggestions if you don't want them.** Version 2.1.326 added the `claudeCode.promptSuggestions` setting to the extension for exactly this purpose: it turns prompt suggestions off.

All four points apply to the VS Code extension specifically, and steps 1 to 3 need 2.1.327, while step 4 arrived one release earlier.